The inbox-manager skill in Anthropic's Small Business plugin puts the full text of every draft reply after the email digest, not inside it. The drafts follow in the same order as the digest's drafted list. This keeps the digest skimmable while letting the owner read any draft before approving. In the artifact rendering, each draft body is a copy block, meaning the style guide's copy-button component, so one reply can be copied and sent by hand without approving the batch.